**Q: What happens if I run hookify's list command in a project where I haven't made any rules?**

You get a short getting-started message. When no rules exist, the `/hookify:list` command in the hookify plugin (Anthropic's claude-plugins-official repository) tells Claude to show the heading "No Hookify Rules Configured" and the line "You haven't created any hookify rules yet."

Three suggestions follow. The first is to use `/hookify` to analyze the conversation and create rules. The second is to create a rule file by hand, such as `.claude/hookify.my-rule.local.md`. The third is to see `/hookify:help` for documentation. The message also includes a sample invocation:

```
/hookify Warn me when I use console.log
```